A video-streaming startup has carefully written instructions stored for Claude in its on-call Slack channel. A new hire drafts a short Terraform block for that channel containing only `enabled = true`, planning to fill in the rest next week.

Applying that draft would lose the instructions. With the Claude Tag resources in Anthropic's Terraform provider, the first `terraform apply` on a channel that is already set up clears every stored setting that the resource's `settings` leaves out, apart from the channel's reply mode. A workspace resource's first apply clears omitted settings too. Cleared settings can't be restored, and clearing them can switch Claude on or off.

The new hire should write each setting worth keeping into `settings` before the first apply, or import the channel instead. The underlying Claude Tag API is in beta, for Claude Enterprise organizations only.